A graduate student in microbiology already works with Claude and has a thesis chapter to ground in published research. She wonders whether there is an add-on that would let her look for scientific papers and analyze them from within Claude.

Elicit is a plugin for that purpose. It is listed on the Claude marketplace at claude.com/marketplace/plugins/elicit, where its one-line description reads "Search and analyze scientific papers". The two verbs match her two needs, which are finding relevant papers and then examining what they say.

To get it, she goes to that marketplace address and selects "Add to Claude", a link that opens in a new tab. The same listing describes what Elicit can do and names the tools that it provides.